**I've used Streamlit on other projects, and I'm assuming the Anthropic Computer Use Demo already has auto reload set up, so I don't need to configure it myself. Is that right?**

Yes. In the Anthropic Computer Use Demo, the `computer-use-demo` project in anthropics/claude-quickstarts, Streamlit is already configured with auto reloading. The Streamlit app is the demo's interface for interacting with the computer use agent loop.

The development setup pairs auto reloading with a mount that puts the repo's code inside the Docker container, so that you can edit files from the host. The development `docker run` command does this with the following option:

```bash
-v $(pwd)/computer_use_demo:/home/computeruse/computer_use_demo/
```